While updating a team runbook, an operations engineer finds an old log of a failed Claude Code install. It ends in one word, `Killed`, and she wonders whether someone trimmed the rest. Nothing has to be missing. Before Claude Code v2.1.200, the macOS/Linux install script exited with only the shell's bare `Killed` line when the `claude install` step was terminated.

From v2.1.200 on, the script explains itself by printing `Installation was killed before it could finish` along with the exit code, and for code 137 on Linux it adds that the system probably ran out of memory. Her runbook can list both forms. On Linux, a lone `Killed` during install usually means the out-of-memory killer ended the step, and the remedy is to free memory or add swap space and rerun the installer.